**Claude Code flat-out denies `time -p make build` if you have Read or Edit deny rules, right? I hit that once and have avoided the command since.**

That behavior was rolled back. Claude Code 2.1.268 had introduced a change that checked Read and Edit deny rules on Bash lines the permission checker can't analyze, such as lines using `eval` or `env -C`. Under that change, commands like `time -p make build` were denied.

Claude Code 2.1.273 (September 15, 2026) reverted it. After the revert, such commands prompted for permission again, so you were asked and could decide. The revert did not auto-approve them; it restored the prompt. If you still see the outright denial, check your installed version with `claude --version`.